**Q: Should I pad my hillclimb state file with empty placeholders for the stuff I don't collect, so the renderer doesn't complain?**

There's no need. The hillclimb renderer, which turns `state.json` into `report.html`, shows what is present and hides what is absent. A state that holds only the three required arrays, `metrics`, `variants` and `examples`, renders fine.

The same rule works in the other direction. When you later add reps (repeated runs of a case), data splits, judge explanations, attachments or confidence intervals (CIs), the renderer displays those as well. You can begin with a minimal v2 state and let the report grow as your eval collects more.